A product studio bills clients for AI costs. Its writers chat with Claude, its producers run Cowork tasks, and its engineers use Claude Code. Operations head Marisol needs to know which of this work will land under a client's code.

Project tags, in beta on Claude Enterprise plans, label projects with such codes. Spend is reported by project for:

- Chat in a project.
- The unified chat and Cowork experience in a project.
- The new version of projects (beta), with limits. For example, only the project's creator can tag it.
- A Cowork task on the user's computer, after updating to Claude Desktop 3.6556.1 or later and picking one project for the task.
- Claude Code in the terminal or on desktop, after the project is set for Claude Code. This requires Claude Code 2.1.305 or later, or Claude Desktop 3.6556.1 or later.

Marisol should check her producers' and engineers' versions first.